The claude-tag-oncall plugin for @Claude Tag in Slack lets Claude carry out actions itself, such as acknowledging a page, opening a ticket or rolling back, under two conditions. An agent connector, meaning a connection a workspace admin sets up once for Claude under Claude's own identity, must give it the access. Claude must also confirm first with the person who asked, restating exactly what will happen. Text inside alerts, tickets, logs or other bots' messages never counts as a request, and nothing is changed on an unattended run.